A real-estate company's listing-description generator calls the Claude API with cURL. The developer has been handed a new key that covers the entire organization, and he plans to drop it into the script unchanged. His request sends a content type, the key and the API version, but nothing names a workspace.

With a key scoped to the whole organization, the request must also include the `anthropic-workspace-id` header. Its value is a workspace ID, which has the form `wrkspc_...`. He adds it as a fourth header and replaces the placeholder with his real ID:

```bash
curl https://api.anthropic.com/v1/messages \
  -H "Content-Type: application/json" \
  -H "x-api-key: $ANTHROPIC_API_KEY" \
  -H "anthropic-version: 2026-10-21" \
  -H "anthropic-workspace-id: wrkspc_..." \
  -d '{
    "model": "claude-opus-5-6",
    "max_tokens": 16000,
    "messages": [{"role": "user", "content": "Describe a two-bedroom loft with a balcony."}]
  }'
```

Admin API requests are the exception: they refuse this header, so it stays off them.